**Status messages in CMEK setup with AWS KMS, and what each one confirms**

Setting up a customer-managed encryption key (CMEK) produces different messages in the Claude Console (Claude Platform) and in claude.ai (Claude Enterprise). Each message marks a specific point in the process.

| Message | Product | Meaning |
|---|---|---|
| **Connected** | Claude Platform | The check started with **Verify** passed |
| **Connection failed** | Claude Platform | That check didn't pass |
| **Workspace settings updated.** | Claude Platform | The key was attached to a workspace |
| **Encryption key configured.** | Claude Enterprise | The key was added |
| **The encryption key couldn't be added.** | Claude Enterprise | The check after adding failed |

On Claude Platform, **Verify** sits next to each key in the **Encryption keys** list. **Connected** reports on the check alone, and attaching is a separate action. To attach, choose the workspace in the dropdown at the top of the Data retention page, pick the key under **Encryption key**, and click **Save**. Then tick the box stating that you have read the CMEK documentation and click **Confirm**. The attachment can't be undone.

Evidence also shows up outside Claude. After the attached key takes effect, Anthropic's calls to it appear in your cloud provider's audit log.

On Claude Enterprise, the result arrives after you click **Add**, and the check can run for up to 30 seconds. When the success message appears, click **Done**. From that point the key protects newly written data, not data written earlier. Adding the key there is permanent too. If the failure message appears, find the cause and try again.